**We confirmed that the Security posture page was turned off for an organization, which explains its 404s. Safe to drop it from our daily Compliance API check?**

Keep calling it. The handling is the same whatever the cause for any organization that returned a 200 from the Security posture endpoint and then a 404 on several runs in a row. Resolve its placeholders (the stand-in records for what your SIEM store or the endpoint lacks) and its unresolved mismatches, with no review. If the organization returns a 200 again, reopen those placeholders and mismatches.